**Update a Telemetry Destination on Claude Platform on AWS: curl pattern**

The beta Update a Telemetry Destination operation changes an OpenTelemetry destination's settings, state or workspaces. On Claude Platform on AWS, the curl pattern combines a regional URL, SigV4 signing, a session token and a workspace header:

```bash
curl https://aws-external-anthropic.$AWS_REGION.api.aws/v1/organizations/telemetry_destinations/$DESTINATION_ID \
    -H 'Content-Type: application/json' \
    -H 'anthropic-version: 2026-10-21' \
    --aws-sigv4 "aws:amz:$AWS_REGION:aws-external-anthropic" \
    --user "$AWS_ACCESS_KEY_ID:$AWS_SECRET_ACCESS_KEY" \
    -H "x-amz-security-token: $AWS_SESSION_TOKEN" \
    -H "anthropic-workspace-id: $ANTHROPIC_AWS_WORKSPACE_ID" \
    -d '{}'
```

The `{}` body is only a placeholder. An update must send at least one field, so fill it in before running the command.